**Q: I'm new to this plugin. What sheets should I expect in the Excel file that datapack-builder produces, and how does it make the file?**

The datapack-builder skill, in the investment-banking plugin of Anthropic's financial-services repository, tells Claude to create a workbook with a standard set of tabs: Executive Summary, Historical Financials, Balance Sheet, Cash Flow, Operating Metrics, Property Performance, Market Analysis and Investment Highlights. Property Performance is included only if applicable. To make the file, Claude is told to use a separate skill, the xlsx skill, for all Excel file manipulation, and to read the xlsx skill's documentation before proceeding. The datapack-builder skill marks that instruction as "CRITICAL".